Tomás inherited a calendar integration whose sign-in flow files a temporary secret under the connection's identifier, then finds it again when the browser returns. A second table remembers which user owns which connection. He has to untangle both.

The integration is a Model Context Protocol (MCP) server that keys OAuth PKCE verifiers and a session-to-user pinning map on the session ID, which SEP-2567 (created 2026-03-11, Final status) removes.

For PKCE, the server already passes a correlation value through the OAuth `state` parameter, because the browser callback is not an MCP request and never carried `Mcp-Session-Id`. The change is to put a server-generated nonce in `state` in place of the session ID. The pinning map defended against session routing being decoupled from authentication, and it is not needed once every request is independently authenticated. The work is mostly mechanical, but Tomás asks for a review because auth code is involved.